**Restoring files from the command line without the SDK**

To restore files to a checkpoint straight from a shell, with no Claude Agent SDK code involved, run Claude Code with three things: an environment variable, the session ID, and the checkpoint's user message UUID.

```bash
CLAUDE_CODE_ENABLE_SDK_FILE_CHECKPOINTING=true claude -p --resume <session-id> --rewind-files <checkpoint-uuid>
```

The prefix is what prevents the "File rewinding is not enabled" error. The SDK would set that variable internally for a session with checkpointing on, but a bare `claude -p` run with `--rewind-files` needs `CLAUDE_CODE_ENABLE_SDK_FILE_CHECKPOINTING` supplied by the caller.